**Is it worth having Claude read main.py before adding one small route?**

*I've been building agents for a while. For a tiny change, like adding an `/items` route to `main.py`, the read step feels like overhead. What does it buy me?*

It buys two things: it prevents errors, and it ensures that the modification fits properly with the existing code. Picture the sequence in a terminal. Claude first reads the 31 lines of `main.py` to understand the current structure. It then updates the file with 5 additions that create an `/items` route returning items. Because Claude inspected the file first, it could add the route safely. This read-then-edit order is environment inspection (letting Claude observe its environment) applied to file operations.